**Optional values a desktop driver has to handle**

Some fields can be missing from mouse and keyboard calls in the beta computer toolset of Anthropic's TypeScript SDK. A click without a target means clicking where the cursor is, and the null or undefined value shows up in `coordinate` on `BetaComputerLeftClickInput`, beside `text` for a held modifier like `"shift"`. No return value is needed, since Claude then reads "Clicked." A key press without a count can be treated as one press; the count is `repeat` on `BetaComputerKeyInput`.

```typescript
protected override async key(ctx: BetaToolsetCallContext, input: BetaComputerKeyInput): Promise<void> {
  await this.display.press(input.text, input.repeat ?? 1); // display: your wrapper
}
```